**The Pod spec `env` block as federation config**

The `env` block of an EKS Pod spec can hold the entire Workload Identity Federation configuration for the Claude API. With these five variables set, an Anthropic SDK client constructed with no arguments reads them automatically, and explicit credentials in code are unnecessary.

```yaml
env:
  - name: ANTHROPIC_IDENTITY_TOKEN_FILE
    value: /var/run/secrets/anthropic.com/token
  - name: ANTHROPIC_FEDERATION_RULE_ID
    value: fdrl_...
  - name: ANTHROPIC_ORGANIZATION_ID
    value: 00000000-0000-0000-0000-000000000000
  - name: ANTHROPIC_SERVICE_ACCOUNT_ID
    value: svac_...
  - name: ANTHROPIC_WORKSPACE_ID
    value: wrkspc_...
```